When a request to Claude includes a JSON schema for the response to follow, that schema may remain in a cache for as long as 24 hours after its most recent use. The prompt and the output Claude generates are treated differently: they are not stored. Claude Platform lists this feature, structured outputs, with qualified eligibility for zero data retention (ZDR), and notes that Covered Models are subject to restrictions.